The skill ai-answer-fact-drift-review belongs to SEO Toolkit & AI Visibility - Automations.app, a Claude marketplace plugin. As the listing describes it, the skill identifies material outdated statements in observed AI-generated answers about a business. Three inputs are specified: actual dated example answers, current primary facts and proof of change.